Claude Code v2.1.299 through v2.1.308 had a problem in the self-hosted runner, the process that executes cloud sessions on your hosts. In those versions the runner released a session once the startup timeout (`--startup-timeout-min`) passed without a `user` or `assistant` message, and it did so even in the middle of a turn such as `/code-review`. The fix is to update both the runner and the child binary to v2.1.309 or later. Self-hosted environments are in public beta on Team and Enterprise plans.